**Is a `.bak` file next to the original fine?**

*My plan: before each edit from Claude's text editor tool, copy `app.py` to `app.py.bak` in the same folder. Simple. Any downside?*

Copying before the edit is the right instinct, but the location is wrong. With `str_replace_based_edit_tool`, your application should have its own backup system that copies files before Claude is allowed to edit them, above all when the code is important or runs in production. The backup directory should sit outside every directory that Claude can edit. A `.bak` file beside `app.py` is inside that editable area, within reach of the same tool it is meant to guard against. Pick a separate folder beyond Claude's editable paths and write the copies there, so you can recover from mistakes.